After an agent on self-hosted Claude Managed Agents tells you which container ran its command, you can look for that container in Docker. The Compose stack's workers run every session in a separate sandbox container, and a label filter shows just those containers. The label to match is `cma-server.sandbox`, used with `docker ps` like this:

```bash
docker ps --filter label=cma-server.sandbox
```